Seeing the same missing-agent notice on resume after resume is expected in Claude Code. When a session's custom agent can't be found, the switch to default tools isn't recorded in the session, so each new resume warns again until you re-create the agent or name another with `--agent <name>`. With `--input-format stream-json`, where the Agent SDK provides agents only after startup, the notice is absent, and the built-in `claude` agent is exempt because the default toolset makes no difference to it. The notice in question says the agent "is no longer available".